**One request, one response, even after a refusal**

An application that calls Claude Opus 5.5 (`claude-opus-5-5`) can get a safety-classifier refusal and still receive an answer from the same API call. The Claude API makes a second attempt on a different model and sends back a single response, so the client needs no retry code for that case. This behavior is server-side fallback, which is in beta. To request it, set the `fallbacks` field and send the `server-side-fallback-2026-07-01` beta. An answer isn't guaranteed: the fallback model can decline as well, and certain refusal categories are excluded from the retry.